Error CS0104 shows up on a file in a podcast show-notes tool right after two branches merge. One teammate had imported `Anthropic.Models.Messages` for ordinary Claude API calls, and another had imported `Anthropic.Models.Beta.Messages` to try a beta feature. Now the compiler can't tell which `MessageCreateParams` is meant.

Both namespaces of the Anthropic C# SDK define that name, and as of version 13.1.0 several beta types have no `Beta` prefix. Importing the two together makes those unprefixed names ambiguous. The safest remedy is to import only the Beta namespace in that file. When non-beta types are still needed there, give the non-beta namespace an alias:

```csharp
using Anthropic.Models.Beta.Messages;
using NonBeta = Anthropic.Models.Messages;  // only if you also need non-beta types
```

After this, a bare `MessageCreateParams` is the beta type for `client.Beta.Messages.*`, and `NonBeta.MessageCreateParams` is the non-beta type for `client.Messages.*`.